# The Types Behind `tools/call` in MCP 2026-07-28

A Model Context Protocol (MCP) server offers tools, and a client invokes one by sending the JSON-RPC method `tools/call`. Version 2026-07-28 of the specification describes the exchange with four types, two for each direction.

**The request.** `CallToolRequest` is the envelope. All four of its fields are mandatory: `jsonrpc` with the value `"2.0"`, `id` (a `RequestId`), `method` with the value `"tools/call"`, and `params`.

**The parameters.** `params` is a `CallToolRequestParams`:

```ts
interface CallToolRequestParams {
  _meta: RequestMetaObject;
  inputResponses?: InputResponses;
  requestState?: string;
  name: string;
  arguments?: { [key: string]: unknown };
}
```

Only `_meta` and `name`, the tool's name, must be present. The first three fields come from the parent type `InputResponseRequestParams`. The two that `CallToolRequestParams` contributes itself are `name` and `arguments`, an object whose keys are strings and whose values may be of any type.

**The response.** A successful answer is a `CallToolResultResponse`, made of `jsonrpc: "2.0"`, `id` and `result`. The `result` field is a union: it holds either an `InputRequiredResult` or a `CallToolResult`, so a client has to be ready for both.

**The result.** `CallToolResult` has this shape:

```ts
interface CallToolResult {
  _meta?: ResultMetaObject;
  resultType: string;
  content: ContentBlock[];
  structuredContent?: unknown;
  isError?: boolean;
  [key: string]: unknown;
}
```

Here `resultType` and `content` are required, and `content` is the list of `ContentBlock` objects that forms the unstructured result of the call. The index signature on the last line permits further string keys. One asymmetry is easy to miss: `_meta` is required in the request parameters but optional in the result.